**We're about to bring Claude Code to a large engineering org. Is there a recommended order of steps, or do people just hand out access and see what happens?**

Anthropic's guide "Scaling agentic coding across your organization" recommends a planned sequence. Chapter 03 says the most successful agentic coding rollouts follow "a deliberate expansion strategy that builds expertise and enthusiasm organically." The strategy has three steps. First, start with power users, a pilot group of developers already comfortable with AI-assisted tools. Second, launch with a hackathon that brings the whole organization in together, with the pilot users as mentors. Third, scale through internal expertise, as those pilot users become internal consultants and lead workshops. Anthropic presents these steps as what it has seen work.